Anthropic's Marketing plugin includes five skills alongside its seven slash commands. The skills are named `content-creation`, `campaign-planning`, `brand-voice`, `competitive-analysis` and `performance-analytics`. The plugin lives in the anthropics/knowledge-work-plugins repository on GitHub, where each plugin bundles the skills, connectors, slash commands and sub-agents for a specific job function.